# Briefing: Zoom Contact Center Voice Events in RTMS

Zoom RTMS keeps its Zoom Contact Center (ZCC) voice events in a dedicated enum, RTMS_ZCC_VOICE_EVENT_TYPE. It is documented next to RTMS_MESSAGE_TYPE, RTMS_EVENT_TYPE and RTMS_STATUS_CODE in the RTMS skill's data-types file, billed as a complete reference for all RTMS enums and constants. The skill belongs to the partner-built Zoom plugin for Claude in Anthropic's knowledge-work-plugins repository.

After the default, 0 UNDEFINED, numbering jumps to 8. The events fall into five groups.

**Answering and ending.** The consumer side has CONSUMER_ANSWERED (8) and CONSUMER_END (9). The matching events for a user or agent are USER_ANSWERED (10) and USER_END (11).

**Hold.** USER_HOLD (12) means the user placed the call on hold, and USER_UNHOLD (13) means the user resumed it.

**Monitoring and takeover.** Monitoring has three events: MONITOR_STARTED (14), MONITOR_TRANSITIONED (15) and MONITOR_ENDED (16). Takeover has one, TAKEOVER_STARTED (17).

**Transfers.** Six consecutive values cover a transfer. TRANSFER_INITIATED is 18, TRANSFER_ACCEPTED is 20 and TRANSFER_COMPLETED is 21, so acceptance and completion are separate events. The remaining three are TRANSFER_CANCELED (19), TRANSFER_REJECTED (22) and TRANSFER_TIMEOUT (23).

**Conferences.** CONFERENCE_CANCELED (24) concerns the conference itself. The other four concern a participant: CONFERENCE_PARTICIPANT_CANCELED (25), CONFERENCE_PARTICIPANT_INVITED (26), CONFERENCE_PARTICIPANT_REJECTED (27) and CONFERENCE_PARTICIPANT_TIMEOUT (28), the highest value in the enum.